A security team looking for somewhere to begin its post-quantum cryptography migration can use guidance that was not written with it in mind. In his December 18, 2026 article "Seven security projects for defenders to start now," Anthropic Cybersecurity Lead Michael Moore pointed all security teams to the NSA's guidance, while noting that its intended audience is National Security Systems.